**Q: I assumed Anthropic's courses were scheduled sessions we'd have to book for everyone. Finding a common slot before our Cowork launch looks impossible. What do we do?**

You don't need a common slot, because Anthropic courses are self-paced and your team can take them on their own time. For a Claude Cowork rollout, Claude Academy recommends sending the course catalog along with your launch announcement, which gives everyone a place to keep learning. You can browse the catalog from the "Share Anthropic courses" item on the Academy's "Set up and govern Cowork" page.